During a harassment inquiry at a hospital system, a witness mentions a nickname that coworkers used for the complainant, and the attorney worries that emails using only that nickname will slip past review. The internal-investigation skill in the employment-legal plugin of Anthropic's claude-for-legal repository addresses this with the third of its pull criteria, the tests that decide whether a document is surfaced into the log. That criterion catches keywords related to the allegation type. The keyword list is drawn from intake and prior log entries, and Claude is told to update it as new terms emerge from accounts.

Two other criteria come first. A document is surfaced if it names any party: the complainant, the respondent, or a witness named in earlier log entries. It is also surfaced if a party authored or received it during the key conduct timeframe. Any one of these three is sufficient.